**Personal hooks stay silent in an untrusted folder**

Even hooks defined in the user's personal `~/.claude/settings.json` do not run when an interactive Claude Code session opens in a folder that has not been trusted yet. The hold covers all settings files, not only those belonging to the project. It lifts once the user accepts the dialog for that folder, or for a parent directory whose trust reaches it. The mechanism is the workspace trust check, which Claude Code performs ahead of running any settings-file hook.